**List Workspace Rate Limits URL on Claude Platform on AWS**

List Workspace Rate Limits, a beta organization endpoint of the Claude API that returns a workspace's rate limits, has this address on Claude Platform on AWS:

```
https://aws-external-anthropic.$AWS_REGION.api.aws/v1/organizations/workspaces/$WORKSPACE_ID/rate_limits
```

The AWS region is written into the hostname, between `aws-external-anthropic` and `api.aws`. `$WORKSPACE_ID` fills the `workspace_id` path parameter and identifies the workspace being queried. The method is GET, and the path after the host matches the one used at `api.anthropic.com`.